# Whose Access Claude Uses in a Slack Thread

Claude Tag, which is Claude working in Slack, can draw on two kinds of access in a channel. One is the access an admin applied to the channel, including the Claude Tag connectors attached to it, and everyone who asks there gets the same access. The other is a member's personal connectors, the tools that person added to their own claude.ai account, such as a calendar or email. Personal connectors in channels are on for every organization on the Team plan, and admins on Team and Enterprise plans manage what Claude holds for review.

A personal connector serves only its owner. Nobody else in the channel can use it, even while standing in the same thread where the owner's task is underway. When a colleague asks Claude for something in that thread, the colleague's request runs with the channel's admin-applied access and not with the owner's connectors.

Direction follows the same line as access. For the duration of a personal-connector task, Claude is designed to take its direction from the member who requested it. Messages that other people add to the thread still reach Claude, but they arrive as information about the task rather than as instructions.

The work also belongs to the requester for permissions and attribution. Claude operates with that member's permissions, so it reaches only what the member's account can reach, and what it does is recorded under the member's name. If Dana asks Claude in a channel to check her calendar and approves the connector use, Claude sees what Dana's account sees and the activity is attributed to Dana.